**Visibility brief for a Claude Enterprise rollout**

The visibility brief for a Claude Enterprise rollout lists three pieces: conversation content (the Compliance API), operational telemetry (OpenTelemetry) and retention. For each piece it names the company process it plugs into and the person who owns that process. A piece with no existing process means building a review process from scratch. It should be flagged before rollout, because those processes take the longest to stand up.